# Annotated listing: a `save_recipe` tool with unbuffered input (Python SDK)

The program below uses fine-grained tool streaming, the Claude API feature that sends tool input to the client as Claude generates it. The numbered comments match the notes underneath.

```python
import json
import anthropic

client = anthropic.Anthropic()
raw = ""

with client.messages.stream(                      # (1)
    max_tokens=65536,
    model="claude-opus-5-6",
    tools=[{
        "name": "save_recipe",
        "description": "Save a recipe",
        "eager_input_streaming": True,            # (2)
        "input_schema": {
            "type": "object",
            "properties": {"recipe": {"type": "string"}},
            "required": ["recipe"],
        },
    }],
    messages=[{"role": "user", "content": "Write and save a detailed bread recipe."}],
) as stream:
    for event in stream:
        if event.type == "input_json":            # (3)
            raw += event.partial_json
    final_message = stream.get_final_message()    # (4)

for block in final_message.content:
    if block.type == "tool_use":
        print(block.input)

try:                                              # (5)
    parsed = json.loads(raw)
except json.JSONDecodeError:
    parsed = None
```

1. `client.messages.stream` enables streaming on the request, which is one of the two requirements.
2. The per-tool flag is the other requirement. Each user-defined tool that needs unbuffered input must set it.
3. No new event types are involved, because the feature reuses the Streaming messages events of standard tool use. Each `input_json` event holds a fragment in `partial_json`, and the fragments join into the full input. This listing keeps a single string, which assumes one tool call in the response.
4. `get_final_message()` returns the finished message. The complete input is `block.input` on each `tool_use` block.
5. The server did not validate these fragments, so the string can be partial or invalid JSON. A response that ends with the stop reason `max_tokens` can also cut a parameter off midway. When the parse fails, the application should be able to return the unparseable input to Claude.